**LiteLLM `config.yaml` for the Anthropic API**

This `config.yaml` points a LiteLLM gateway for the Claude for M365 Office add-ins directly at the Anthropic API. It defines `claude-opus-4-7`, takes the API key from `ANTHROPIC_API_KEY`, and reads the master key from `LITELLM_MASTER_KEY`, which must be set before startup or the proxy accepts unauthenticated requests. LiteLLM is third-party software that Anthropic doesn't endorse, maintain, or audit, and the example may become outdated.

```yaml
model_list:
  - model_name: claude-opus-4-7
    litellm_params:
      model: anthropic/claude-opus-4-7
      api_key: os.environ/ANTHROPIC_API_KEY

litellm_settings:
  drop_params: true

general_settings:
  master_key: os.environ/LITELLM_MASTER_KEY
```